**The five-minute limit on Claude Code web downloads**

Five minutes is how long a WebFetch download in Claude Code can run before it fails. When Claude says it couldn't fetch a page because the download ran out of time, this limit is the cause. The limit is adjustable, and the variable that controls it is `CLAUDE_CODE_WEBFETCH_DEADLINE_MS`.